**Q: I've tried `/ship` in Claude Code, but sometimes it's more than I need, and sometimes I'd rather have fixes come from the cloud. What else is there?**

`/ship` and `/steward` run in your own session and keep working on a pull request. Claude Code offers three other features for reviews and fixes:

- **A review and nothing else**: run `/code-review`.
- **Fixes as feedback arrives, from a cloud session**: use Auto-fix or `/autofix-pr`.
- **Agents for whole repositories, billed to an organization**: use Claude Ship.

For the days when you only want a second look at your change, `/code-review` fits. When you want a cloud session to handle incoming feedback, choose Auto-fix or `/autofix-pr`. Despite the similar name, Claude Ship is a separate feature from the `/ship` command.